`ReadResourceResult` is the object a Model Context Protocol (MCP) server returns for a `resources/read` request in the 2026-07-28 schema. Four fields are required: `resultType` (a string), `ttlMs` (a number), `cacheScope` (`"public"` or `"private"`) and `contents`. The `_meta` field, typed `ResultMetaObject`, is optional. An index signature permits additional keys.

```typescript
interface ReadResourceResult {
  _meta?: ResultMetaObject;
  resultType: string;
  ttlMs: number;
  cacheScope: "public" | "private";
  contents: (TextResourceContents | BlobResourceContents)[];
  [key: string]: unknown;
}
```